**JSON shape of an `academy_enrollment` in progress**

`academy_enrollment` is the Admin API object for a member's enrollment in a Claude Academy course. Its times are in UTC. This one is for a course that the member has started and not completed:

```json
{
  "type": "academy_enrollment",
  "id": "acen_01JABCDEFGHXYZ",
  "actor": {
    "type": "user_actor",
    "user_id": "user_01J3K4L5M6N7P8",
    "email_address": "sam@example.com"
  },
  "course_id": "acco_tk9do23ky8ac",
  "course_title": "Claude Code 101",
  "status": {
    "type": "in_progress"
  },
  "created_at": "2026-10-03T16:20:00Z",
  "updated_at": "2026-10-04T09:12:30.500000Z",
  "badge_issued_at": null
}
```

The member's details are nested under `actor`, and the status is an object with its own `type`.